**Can a regular team member complete the profile link?**

*The engineer I work with at a customer isn't an admin of their Anthropic organization. Can she finish the Verification Portal step anyway?*

Not for that organization. Linking a user profile takes an admin or owner, and the Verification Portal shows everyone else **Admin access needed** with no way to link.

She has one option herself: switch to an organization in which she is an admin or owner. Failing that, let the customer know that an admin or owner of their Anthropic organization has to open the enrollment link. Since the link lasts about an hour, create it when that person is ready.